A parking-permit bot is asked something harmless that its main model would never decline, yet the call fails at once. The only recent change was a new list of backup models.

The cause is up-front validation in server-side fallback (beta, Claude API). Before the first model runs, the API checks a request with a `fallbacks` list against every named model. After settings resolve, the request has to be valid as a direct request to each one, even if no fallback would ever happen.

The developer compares the bot's features with each listed model. Forced tool use has to be accepted by all of them. Async tools need support on all of them, and so do `system` messages if the request contains any. Permit photos sent with `"oversized_image": "error"` are checked against every listed model, and the target size in the error fits all of them.